**Step 3, "Create Mandatory Charts", in the initiating-coverage skill**

Step 3 of Task 4 (Chart Generation) in the initiating-coverage skill is titled "Create Mandatory Charts". The skill is part of the equity-research plugin in Anthropic's `anthropics/financial-services` GitHub repository. This step supplies Python code for the charts marked mandatory. Among them are revenue by product as a stacked area chart (chart_03), revenue by geography as a stacked bar chart (chart_04), and discounted cash flow (DCF) sensitivity as a heatmap (chart_28). Each of those three has its own function, called right after its definition:

```python
create_revenue_by_product_chart()
create_revenue_by_geography_chart()
create_dcf_sensitivity_heatmap()
```